Shake/Vibrate is one of the animation concepts in slack-gif-creator, Anthropic's skill for building animated GIFs for Slack. The effect offsets an object's position with an oscillation. The offset comes from `math.sin()` or `math.cos()` applied with the frame index, meaning the number of the frame being drawn. It can be applied to the x position, the y position, or both. Small random variations are added so that the movement feels natural.